A participant at Code with Claude 2026 who notices danger, or sees that they or someone else is in distress, is expected to tell conference staff. Three other duties sit alongside that one: following every request from staff and venue personnel, honoring the confidentiality and intellectual property designations on all sessions and materials, and showing respect and consideration to every participant. Together these make up the "Expected Behavior" list in the Code with Claude Code of Conduct.